**Why the MCP tunnel proxy needs its own certificate, and how `openssl` makes one**

The proxy in an MCP tunnel deployment on Claude Platform (research preview) accepts plain WebSocket connections. Encryption happens one layer in: TLS runs inside the WebSocket stream, an arrangement called inner TLS, and it uses the server certificate. With manual provisioning of the Helm chart (no programmatic access), the operator produces that certificate with `openssl` 1.1.1 or later.

First comes a self-signed certificate authority, valid for 3650 days. Its three extensions are spelled out on the command line so the result meets the tunnel's certificate requirements whatever the distribution's `openssl.cnf` contains.

```bash
export TUNNEL_DOMAIN=YOUR_TUNNEL_DOMAIN_HERE
mkdir -p mcp-tunnel/data
cd mcp-tunnel

openssl req -x509 -newkey rsa:2048 -nodes \
  -keyout data/ca.key -out data/ca.crt \
  -days 3650 -subj "/CN=mcp-tunnel-ca" \
  -addext "basicConstraints=critical,CA:TRUE" \
  -addext "keyUsage=critical,keyCertSign,cRLSign" \
  -addext "subjectKeyIdentifier=hash"
```

Next is the 90-day server certificate. Its subject alternative name (SAN) has to include the wildcard `*.<tunnel-domain>`, which an extension file supplies. Passing that file through `-extfile` works on OpenSSL 1.1.x, whereas `-copy_extensions` exists only from OpenSSL 3.0.

```bash
cat > data/tls.ext <<EOF
subjectAltName = DNS:${TUNNEL_DOMAIN},DNS:*.${TUNNEL_DOMAIN}
authorityKeyIdentifier = keyid,issuer
extendedKeyUsage = serverAuth
EOF

openssl req -newkey rsa:2048 -nodes \
  -keyout data/tls.key -out /tmp/server.csr \
  -subj "/CN=${TUNNEL_DOMAIN}"
openssl x509 -req -in /tmp/server.csr \
  -CA data/ca.crt -CAkey data/ca.key -CAcreateserial \
  -out data/tls.crt -days 90 \
  -extfile data/tls.ext
```

The two CA files then go separate ways. `data/ca.crt` is registered in the Claude Console. `data/ca.key` stays with the operator in durable, secure storage, since signing the next server certificate at renewal depends on it.